**Forum thread: which key does a Claude Tag import job need?**

**Question.** I'm writing a job that imports our existing Slack channels into Terraform using the `anthropic_beta_claude_tag_*` resources in Anthropic's provider. The `import` blocks are written. How does the provider authenticate, and what do I run next?

**Accepted answer.** First confirm that you're a Claude Enterprise organization, since the Claude Tag API behind those resources is a beta restricted to them, and that you have met that API's prerequisites.

Authentication uses an Enterprise Admin API key. The provider picks it up from the environment, so expose it to the job as `ANTHROPIC_API_KEY`. Separately, the provider block needs `organization_id`, set to your Claude Enterprise organization's ID.

Two scopes matter on that key:

- `read:claude_tag` is always required.
- `write:claude_tag` is required on top of it to apply changes.

Assuming each block looks like this one, with Claude Tag's `slch_` ID for the channel,

```hcl
import {
  to = anthropic_beta_claude_tag_slack_channel.incidents
  id = "slch_011CZkZmRt4vNq8sHbYw2KdX"
}
```

the next command is:

```
terraform plan -generate-config-out=channel.tf
```

Terraform writes a resource block to `channel.tf` that holds the settings currently stored for the channel. Build a pause into the job at this point so that someone reviews the generated settings. After that review, run `terraform apply`. The `import` block has then done its work and you can delete it.

**Follow-up.** Does this cover workspaces too?

**Reply.** Yes. The key, scopes and commands are the same. The block points at an `anthropic_beta_claude_tag_slack_workspace` address and carries the workspace's `slws_` ID.